Subbly is an ecommerce platform with a plugin listed in the Claude marketplace, at claude.com/marketplace/plugins/subbly. Its listing carries the tagline "The all-in-one ecommerce platform" and describes it as an all-in-one ecommerce platform that allows its users to use AI to launch, run and grow any ecommerce or subscription ecommerce business model. The listing includes an "Add to Claude" link.